The three local session endpoints of the Claude Enterprise Compliance API (list, retrieve, and messages) count against the shared Compliance API rate limit only. The second request budget that governs the remote session endpoints does not apply to them. When local sessions are not available to your parent organization, all three respond with 404 and the message `Local sessions are not available.` While session listings or captured content are temporarily unavailable, the response is 503.